**Will `limit=10` silently cut my member audit short?**

*Our Anthropic org has well over ten people, and the sample I copied passes `limit=10`.*

Your audit will see everyone. In the Python SDK, `limit` on the Admin API's member list sets how many users come back per page, and the iterator requests further pages as the `for` loop advances:

```python
for user in client.beta.organization.users.list(limit=10):
    print(f"{user.id}: {user.email} ({user.role})")
```

Each item exposes `id`, `email` and `role`. The `ant` CLI treats the matching flag differently: in `ant beta:organization:users list --limit 10`, `--limit` caps the results. A raw `GET /v1/organizations/users?limit=10` with curl returns one page per request.